# Which git settings a marketplace clone reads

Git keeps configuration at more than one level. Settings written with `git config --global` and settings written with `git config --system` live in different places, and the difference matters when Claude Desktop on 3P clones a plugin marketplace, the git-hosted catalog that distributes an organization's plugins.

The clone reads git's system-level configuration and skips anything made with `git config --global`. This explains a confusing report: git reaches the repository from the user's terminal, yet the marketplace fails inside Claude Desktop. Any setting that the clone depends on, `http.sslBackend` for example, belongs in the system-level file on every device. On Windows, each setting is written from a terminal opened as an administrator:

```powershell
git config --system <key> <value>
```

One setting doesn't help. Making `http.sslVerify` `false`, whether for all addresses or only for the marketplace's address, leaves certificate verification on for the clone.

Credentials follow a different rule. An entry whose `credentialKind` is `"userGit"` takes its credential from the user's git credential helper, and that lookup is separate from the clone and reads both the system and the global level. When the helper returns nothing for the repository's host, Claude Desktop reports "host git credential helper returned no credential". The user resolves this in their own terminal:

```
git ls-remote <repository URL>
```

Completing the sign-in lets the credential helper store the credential. The user then clicks **Retry** in the banner on the **Plugins** page.